An HTTP 403 error is what Google Cloud sends back when someone calls a route of Claude Models on Google Cloud (Anthropic managed) without holding the permission for it. A developer checking for this cause has a single permission to look for, since one is needed per route. These permissions all belong to the service named `claude.googleapis.com`, and the access control system that enforces them is Google Cloud IAM.